**Q: We finished setting up Legal Clinic in Claude, and now I want a different supervision style. I figure I can change just that without redoing the whole setup, correct?**

Correct. The Legal Clinic plugin includes a skill named customize, which offers guided customization of your legal clinic profile. It exists so you can change one thing without re-running the whole cold-start interview, the professor's one-time setup handled by the cold-start-interview skill. Supervision style is among the things customize can adjust. It can also change the clinic profile, the jurisdiction or the practice-area templates.